When Claude needs to read a file or see what a directory holds, it sends the text editor tool a `path`, optionally accompanied by a `view_range`, and the application replies with the file contents or the directory listing. That operation is `view`. It is one of four commands in the Claude API's `text_editor_20250728` tool, alongside `create`, `str_replace` and `insert`, and the chosen command is found in `tool_use.input.command`.